**Q: A colleague suggests dropping the user profile ID to get past `grant_required` on a bucket registration. Is that a safe workaround?**

No, don't retry without the user profile ID. The `grant_required` error can come up in Enterprise Frontier Safeguards (EFS) on Claude Platform when you, as a platform that offers EFS to its customers, register a customer's bucket with that customer's user profile ID. The fix is to contact your Anthropic account team.

If the registration is automated, treat `grant_required` as a stop condition: surface the error to someone who can reach the account team, and make sure that no fallback path resubmits the registration with the customer's user profile ID removed.